A security review tool that downloads plugin archives from a Claude Enterprise organization, and also consults User management and Compliance API read endpoints, can do all of that under one scope. That scope is `read:org_audit`. Every Plugins API `GET` request is permitted with it. The tool cannot use it to upload, delete or reconfigure a plugin, since writes are not granted, and it cannot use it to validate a marketplace.